Every Monday, a platform engineer starts the same Claude Code job by hand, and she would also like a job to fire when another system sends a webhook. In Claude Enterprise custom roles, the Scheduled tasks capability, formerly called Routines, covers both wishes. It lets members create scheduled and webhook-triggered routines that run Claude Code autonomously in the cloud. Her admin grants it by editing a custom role assigned to her group in Organization settings > Roles.

The toggle reaches beyond Claude Code. Turning Scheduled tasks off also turns off scheduled tasks for Cowork in the cloud and scheduled routines in the new unified Claude experience. An admin who disables it to stop unattended coding runs therefore removes those two kinds of scheduling from the role as well.